Before allowing staff to carry their Claude data to new machines, a systems manager at a logistics company wants to know exactly what leaves each laptop. The company uses Claude Desktop on third-party (3P), where `exportEnabled` under `claudeAiImport` (with `enabled` on) lets users export a zip file.

In current versions (4.23118.0 or later, and 18.19841.0 or later for designs and decks), that file holds:

- Sessions with attached and output files
- Projects and their files
- Memory, scheduled tasks, saved skills, uploaded plugins, and some app preferences
- Designs and slide decks
- Commands, arguments, and environment variable names of local MCP servers
- Paths of other folders that projects use, and of folders and files that scheduled tasks use

The contents shrink if the manager sets `allowedOrganizationUuids`. The file then contains only sessions, their files, and project names and instructions. The zip isn't encrypted.